It is an hour before a release cutoff, and Adaeze has six comments from Claude on her pull request. She has time for perhaps two fixes and needs to know which matter most.

Code Review, Claude's managed service for reviewing GitHub pull requests, puts one of three severity markers on every finding:

- 🔴 **Important**: a bug that should be fixed before merging.
- 🟡 **Nit**: a minor issue that is worth fixing.
- 🟣 **Pre-existing**: a bug that was already in the codebase before this pull request.

Adaeze starts with the red markers, since those are the bugs Claude says should be fixed before the merge. The yellow ones are smaller problems. A purple marker tells her that her change did not introduce the bug, although the bug is in the code.